**Geometry paths in `rfq-to-quote` compared**

The `rfq-to-quote` skill in the Claude for Manufacturing plugin accepts an RFQ (request for quote) and its drawings as PDF, XLSX, DOCX, image, email body or STEP. However many attachments arrive, the package is one inquiry. At step 2 the skill fills in an intake form, keeps missing items apart from ambiguous ones, notes how each tolerance was read, and assigns each line a `geometry_path`. Step 7, the design step, uses that path to build an internal estimating model in Autodesk Fusion.

| `geometry_path` | Starting point | Treatment at step 7 |
|---|---|---|
| `C2` | Drawing | The model is built from the drawing. |
| `B` | Prior part | The prior part's model is saved as new, and the prior model is never overwritten. |
| `A` | Text only | The model comes from text specs and supports only a ROM (rough order of magnitude estimate). |
| `C1` | STEP file | The file is imported and treated as unverified. |

A fifth value, `none`, is also available at step 2. An integrity check runs before and after every CAD step.

The model is not always the basis of the price. Step 6, which pulls cost history and routings, runs ahead of step 7 because a current-revision routing turns the design into a cross-check. Step 7 can be skipped. Gate 3, where the estimator confirms the design, cannot: a repeat part stops there too, on its routing and tolerances.

Fusion means the desktop app, open, with the connector, and it serves the design step and CAM hours. Like Microsoft 365 and NetSuite or Infor M3, it is read where connected but not required. When Fusion is missing, the skill uses hand-entered features or no design step, labels which, and does not stop at step 7.